**What do I send instead of `bucket_width` on the new analytics endpoints?**

Send `time_bucket_width`. When a Claude Enterprise integration moves from the legacy reports to the beta Usage and Cost Analytics API (`/v1/organizations/analytics/usage` and `/v1/organizations/analytics/cost`), the parameter that splits results into time buckets is renamed, and the values it accepts stay the same.

Watch the default, too. On the legacy `usage_report` and `cost_report`, leaving out `bucket_width` gives you `1d`. The new parameter is optional and has no default, so omitting it yields totals for the whole range. If your old code relied on implicit daily buckets, add `time_bucket_width=1d` explicitly, along with an `ending_at`, which is required whenever `time_bucket_width` is set.